Amara administers her company's claude.ai organization. The proxy VM for their own Claude Code runners is built, the script that saves the key is waiting at its `Agent proxy key:` prompt in her terminal, and she needs the credential itself.

Keys for the self-hosted Agent Proxy (public beta) are issued on claude.ai by someone with permission to manage the whole organization. For an environment's first key, all its runners must already be on Claude Code v2.1.352 or later. Amara goes to **Organization settings > Cloud environments**, opens the self-hosted environment, and on the **Configuration** tab, under **Agent proxy keys**, clicks **Issue agent proxy key**. She gives it a label and a lifetime, and plans to replace it before it expires.

The key appears only once. She enters it right away into the waiting script, skips the dialog's next steps, sees `Saved`, and doesn't print the key file.